**Q: When Anthropic's `pdf` skill sends PDF tables to Excel, it treats each table's first row as the column headers, doesn't it?**

It does. The `pdf` skill in the anthropics/skills repository combines pdfplumber with pandas, and each non-empty table becomes `pd.DataFrame(table[1:], columns=table[0])`: the first row supplies the column names and the remaining rows are the data. Only if any tables were found does it join them with `pd.concat(all_tables, ignore_index=True)` and save them with `to_excel("extracted_tables.xlsx", index=False)`.

```python
import pdfplumber
import pandas as pd

with pdfplumber.open("document.pdf") as pdf:
    all_tables = []
    for page in pdf.pages:
        tables = page.extract_tables()
        for table in tables:
            if table:  # Check if table is not empty
                df = pd.DataFrame(table[1:], columns=table[0])
                all_tables.append(df)

# Combine all tables
if all_tables:
    combined_df = pd.concat(all_tables, ignore_index=True)
    combined_df.to_excel("extracted_tables.xlsx", index=False)
```